"Check that vendor's pricing page" names a specific page yet gives no address for it. Web fetch on Claude Platform can only open URLs that have already appeared in the conversation, so something has to find the address before the page can be read. The same holds for a named article, README or documentation section. For a supported model like `claude-opus-5-6` to handle such requests, enable the web search tool alongside web fetch, which lets Claude locate the resource first.